Submitting Claude requests as a batch is something a Swift app cannot do through Apple's Foundation Models framework. The framework's provider protocol has no way to express that kind of work, and features it cannot express are not passed through. Batch processing is consequently one of the listed gaps in Claude for Foundation Models, the beta package that connects the framework to the Claude API, alongside stop sequences and token counting.